Elena decides which requests her gear shop will bid on, and her colleague prices the ones she accepts. The ERP connection was never set up, and she fears both of them will get thinner answers without noticing.

In Chain 1, RFQ to quote, of the Claude for Manufacturing plugin, both the quote-build step and the intake's bid/no-bid decision depend on cost history. If the ERP is not connected, both degrade to document-based comparables, meaning similar jobs drawn from documents instead of system cost records. The quote-build skill requires the chain to say so rather than quietly produce weaker output. Elena will be told that her bid decision rests on document-based comparables, and her colleague will be told the same about the quote.